`## Role` is a heading at the top of the practice profile, the CLAUDE.md file written by the cold-start-interview skill of the litigation-legal plugin (GitHub repository anthropics/claude-for-legal). It stores the user's answer to the question of how they work litigation, as one of four values:

```
in-house | firm-associate | solo | other
```

Downstream skills in the plugin read the value to pick their defaults, for example the chronology mode, which commands are primary and which vocabulary to use.